A model-railway layout advisor has not changed its configuration in a while. Track-geometry questions go to `claude-opus-4-7` and quick parts lookups go to `claude-haiku-4-5-20251001`. Hobbyists want to see the reasoning behind a suggested curve radius, and the developer assumes a migration to a newer model has to come first.

Both models already support streaming thinking summaries, the stable Claude Platform feature that streams a summary of Claude's thinking ahead of the answer. Six version 4 models are supported:

- Opus: `claude-opus-4-8`, `claude-opus-4-7`, `claude-opus-4-6` and `claude-opus-4-5-20251101`
- Sonnet: `claude-sonnet-4-6`
- Haiku: `claude-haiku-4-5-20251001`

Summary text arrives in `thinking_delta` events and the answer in `text_delta` events. The Thinking configuration reference describes what each model does with each value of the `thinking` field, which the developer should check for both models.